One team at a game-localization studio wants to change a single Claude Platform workspace so that it can carry publishers' traffic, and it assumes that colleagues elsewhere in the organization won't notice anything. The change is to turn on Enterprise Frontier Safeguards (EFS), and one of its consequences reaches past that workspace.

Enabling EFS switches off Anthropic Human Review, which is an Anthropic team's review of what safety monitoring finds. This happens whether the workspace is freshly created or already exists. With Human Review off, Claude Code data sharing in the Development Partner Program stops for the whole organization, not only for the workspace that changed. If anyone in the studio's organization takes part in that sharing, the team should tell them before flipping the setting. Customers' traffic and the studio's own internal use of Claude also belong in separate organizations; separate workspaces aren't enough.